Midway through downgrading the server behind a warehouse inventory assistant, an operator sees an error that says to delete a stored credential for the stock-lookup tool. Clearing it looks like the quickest way forward.

The operator should not follow that message. In self-hosted Claude Managed Agents, a `wag` credential in a vault belongs to workload authorization grants, the beta feature that gets each agent an OAuth access token for a protected MCP server. Rollback preparation includes saving the API's record of each active `wag` credential. During the rollback, every credential with a saved record stays in place, and so does the vault holding it, even when an error recommends deleting the credential.

Removal has a side effect: when a `wag` credential or its vault is deleted or archived, running sessions call the MCP server with another credential or none.